**Q: We build on the Claude Agent SDK and never assemble `messages` ourselves. Is the preserved-thinking check still our problem?**

That depends on your system prompt. Preserved thinking is the Claude API check that ties each `thinking` block to the conversation before it, so editing earlier content invalidates that reasoning. When the Claude Agent SDK manages the history and the system prompt you give it stays the same, you have nothing to migrate. If your code changes that prompt, the exemption no longer covers you, and you should review the integration like any custom harness. Three other products are exempt with no system-prompt condition: Claude Code, claude.ai and Claude Managed Agents, whenever they are the ones managing the conversation history.